`CLAUDE_RUNNER_CHECKOUT_PATH` is the variable that tells a `checkout` lifecycle hook where to leave a repository's working tree. The hook is a script that replaces the runner's built-in clone and fetch in Claude Code self-hosted environments (public beta on Team and Enterprise plans). The path is absolute, and its last folder is named `<repo-owner>-<repo>`, for example `acme-api`. Each repository in a session gets its own folder, even when two names differ only in case. If a session lists `acme/api` first and `Acme/API` second, they are checked out into `acme-api` and `Acme-API-2`.